Session runtime in Claude Managed Agents takes the place of the code execution tool's container-hour billing model. Session runtime is the charge for the time a session's status is `running`, at $0.08 USD per session-hour under Anthropic's pricing (AWS bills sessions on Amazon Bedrock instead). Container hours are not billed separately on top of it, so they don't belong in an estimate of what a Managed Agents session costs.